A product engineer at an events startup changed which Zoom permissions her app asks for. Soon after, attempts to renew users' access began failing with a message calling the renewal token invalid, even though the token looks intact.

The OAuth error reference in the Zoom plugin, a partner-built Claude plugin for planning, building and debugging Zoom integrations, lists this as error 4711, "Refresh token invalid." A refresh token is what an app uses to get new access, and scopes are the permissions attached to a token or an app. The wording points at the token, but the described cause is that the token's scopes do not match the client's scopes.

Her next step is to put the two lists side by side, token scopes against client scopes, and verify that there is no mismatch between them.